**`claude auth logout` when removing a device from Claude for Government**

`claude auth logout` is the terminal command that signs a user out of the Claude Code command-line tool:

```bash
claude auth logout
```

It is the first step in taking a device out of the Claude for Government setup, in which Claude Code is in early access. The device's users run it in a terminal. After they have signed out, the administrator removes the managed settings, meaning the system file, macOS configuration profile, or machine-level Windows policy that directed users to the agency's gateway sign-in.